**Q: I remember the beta user profiles resource in the Go SDK having its own shape and sending a beta value automatically. Is it still separate from the GA one?**

A: That changed in version 2.19.0 of the Anthropic Go SDK (anthropic-sdk-go, 2026-12-07). The beta user profiles resource stopped sending a beta value by default, and it took on the same fields as the generally available resource, plus `policy_attestations`. It kept the enrollment URL method. The release also added eligibility list methods (list, retrieve and download), the fields `programs`, `enforcement_status` and `enforcement_actions`, and a filter on enforcement status when listing. Reading or writing `policy_attestations` required passing the beta value `platform-efs-attestation-2026-11-05`.